**Filter conditions for Notion `title` and `rich_text` properties**

The `title` and `rich_text` properties in the Notion API accept the same eight filter conditions:

```
equals, does_not_equal, contains, does_not_contain,
starts_with, ends_with, is_empty, is_not_empty
```

Three other property types, `url`, `email` and `phone_number`, are filtered with text conditions too. The notion-api skill in Anthropic's claude-tag-plugins repository lists these conditions in its reference on Notion property types.